**What does "Add it" do on the Claude IP allowlist page, and can I use it while I'm blocked?**

**Add it** puts your current address on the allowlist (a beta feature). It's meant for a locked-out admin or owner, which in Claude Enterprise means an owner or primary owner. You can reach it from a blocked address only if the "access this settings page from any IP address" checkbox is selected. In that case, open the Claude Console or Claude in a browser and click **Open IP allowlist**, or go directly to the Security page (**Organization and access** in claude.ai). Turning the allowlist off is the alternative to adding yourself. Whichever you choose, click **Save** and confirm, and allow up to 15 minutes for access to return.